# How to Register and Remove Zoom Video SDK Web Listeners with One Class

The event-handling guide in the Zoom plugin for Claude shows a class called `ZoomEventHandler` that gathers the listeners of a Zoom Video SDK for Web app in one place. These steps follow its design.

**1. Construct it with `client` and `stream`.** The constructor stores both and creates an empty `Map` to remember handlers.

**2. Register through a tracking helper.** The class's own `on(event, handler)` method calls `client.on` and then saves the handler in the map under the event name. Its counterpart, `destroy()`, calls `client.off(event, handler)` for each saved entry and clears the map.

```javascript
constructor(client, stream) {
  this.client = client;
  this.stream = stream;
  this.handlers = new Map();
}

on(event, handler) {
  this.client.on(event, handler);
  this.handlers.set(event, handler);
}

destroy() {
  this.handlers.forEach((handler, event) => {
    this.client.off(event, handler);
  });
  this.handlers.clear();
}
```

**3. Group registrations by topic.** Calling `init()` runs eight setup methods, for connection, participant, video, audio, share, chat, recording and device events. Every handler is bound with `.bind(this)`.

```javascript
setupDeviceEvents() {
  this.on('device-change', this.handleDeviceChange.bind(this));
}
```

**4. Fill in the handlers.** The class's `handleDeviceChange()` only logs a line. The event `device-change` fires when a device is plugged in or removed, and the guide's standalone handler, which takes no payload, refreshes the lists by calling `stream.getCameraList()`, `stream.getMicList()` and `stream.getSpeakerList()`.

**5. Tear down on leaving.** A separate `connection-change` listener calls `destroy()` once the state is `'Closed'`.

```javascript
const eventHandler = new ZoomEventHandler(client, stream);
eventHandler.init();

client.on('connection-change', (payload) => {
  if (payload.state === 'Closed') {
    eventHandler.destroy();
  }
});
```